**I switch on `result.type` and throw on anything besides `completed`, `stopped` or `error`. Strict is good, right?**

Not here. In Claude Managed Agents (beta), `workflow_run.status_ended` closes a workflow run (one execution of an agent-written program that runs many agents), whatever its `result` holds. An unrecognized `result.type` means a run that ended some other way, so mark it ended. An unrecognized `error.type` is still an error. In Python, with the event parsed into a dict:

```python
result = event["result"]
if result["type"] == "error":
    outcome = "error"   # for any error.type, known or not
elif result["type"] in ("completed", "stopped"):
    outcome = result["type"]
else:
    outcome = "ended some other way"
```

The known error types are `timeout_error`, `program_error`, `thread_limit_error` and `unknown_error`.